Next.js has two routing systems, the App Router and the Pages Router, and an official Zoom Video SDK starter exists for each within a single GitHub repository. According to the framework reference of the partner-built Zoom plugin for Claude (in Anthropic's knowledge-work-plugins repository), App Router users go to the repository itself, while Pages Router users switch to its `pages-router` branch. The repository is `zoom/videosdk-nextjs-quickstart`, found at `https://github.com/zoom/videosdk-nextjs-quickstart`.